**Moving an organization webhook receiver to a new hostname**

Suppose your receiver for organization webhooks (beta, Claude API) is moving from one domain to another. Forwarding the old address looks like the easy route, but it breaks delivery.

**Don't redirect.** Anthropic automatically disables an endpoint that answers with any `3xx`. It does the same when the URL resolves to a non-public IP address, so an internal staging host is no substitute, and when deliveries keep failing. Events that occur while the endpoint is disabled are skipped for good.

**Prepare the new host.** It has to return a `2xx` status within 5 seconds of each delivery, leaving slow processing for afterward. Other statuses and missing responses all count as failed attempts. The URL must use HTTPS on port 443 with a public domain name.

**Change the URL in place.** The Admin API updates an endpoint with `POST` on its own path. Besides `url`, an update can set `name`, `description`, `enabled_events`, or `state`.

```http
POST /v1/organizations/webhooks/wep_011CZkZDf8HnUq2mTxRbVn4s
anthropic-beta: webhooks-2026-10-07

{"url": "https://hooks.example.com/anthropic-webhooks"}
```

A `GET` on the same path shows the result. Alternatively, create a second endpoint with `POST /v1/organizations/webhooks` and remove the first with `DELETE` on its path. The new endpoint comes with its own signing secret.

**If the endpoint was already disabled.** Fix the cause, then include `"state": "enabled"` in an update request. That turns it back on whether you or Anthropic disabled it. Afterward, check your keys or buckets directly for anything you missed.